Self-serve seat management is one of the admin controls that Anthropic announced for Claude business plans on August 20, 2025. It lets admins do three things through the admin panel: purchase new seats, directly manage seat allocation, and provision users. Both the Claude Team plan and the Claude Enterprise plan include it.